The address mcp.makebox.ai is where the Makebox connector connects. That connector appears among the included components of a Claude marketplace plugin that uploads photos and videos from a folder to many Etsy listings after the seller checks how Claude matched them. The plugin that bundles Makebox is called Bulk Photo & Video Upload for Etsy.